Claude Desktop on 3P (third-party) is controlled through managed-configuration keys, which are named settings such as `inferenceProvider` or `egressProxyUrl`. A key has three default delivery routes: an administrator can set it in an MDM profile, set it in the local configuration file, or have a bootstrap server return it. Those three routes apply to every key unless a label in that key's entry in the configuration reference says otherwise, so the entry needs checking before a route is chosen.